# How to set up async tools in Python on the Claude Messages API

Async tools let your application answer a slow custom tool call at once and deliver the outcome later. They need no beta header of their own. These steps use the Anthropic Python SDK and a `run_tests` tool that takes minutes.

**1. Raise the retry count.** The SDK retries twice by default. With only two retries, a brief API overload would end your loop while a test run is still in progress.

```python
import anthropic
from concurrent import futures

client = anthropic.Anthropic(max_retries=10)
```

**2. Declare the wait tool beside your own tools.** Claude calls `wait` when it has nothing else to do or say until a result arrives.

```python
tools = [
    {
        "name": "run_tests",
        "description": "Run the test suite of one package. A run takes minutes.",
        "input_schema": {"type": "object", "properties": {"package": {"type": "string"}}, "required": ["package"]},
    },
    {"type": "wait_20261101", "name": "wait", "max_wait_seconds": 600},
]
```

`max_wait_seconds` is the longest single wait. The API passes that number on to Claude, and enforcing it is the job of your code.

**3. Start slow work in the background and reply immediately.** Here `run_tests` is your function that does the work, and `tool_use_id` and `package` come from Claude's call.

```python
executor = futures.ThreadPoolExecutor()
running = {}  # futures by tool_use id

running[tool_use_id] = executor.submit(run_tests, package)
first = {"type": "tool_result", "tool_use_id": tool_use_id,
         "content": f"Started the tests of {package}. They are still running.",
         "status": "running"}
```

Quick tools skip this step: run them directly and return a final result as for any tool call.

**4. Send the outcome under the same id.** Block until the first call completes, for `seconds` at most:

```python
futures.wait(running.values(), timeout=seconds, return_when=futures.FIRST_COMPLETED)
```

Then collect every future that is done, since several may have finished. Each one gets a second `tool_result` with its original `tool_use_id`. A success carries the output and omits `status`. A failure carries the error text and `"status": "failed"`.